**Q: Which beta header do I need for computer use on Claude Sonnet 5.6? Mine must be stale, since the tool gets refused.**

None. If the 400 says `does not support tool types: computer_20251124`, the tool type is the problem. Declare the toolset instead:

```json
{"type": "computer_toolset_20260801"}
```

Send it with no beta header, no `name` and no display size, and update your agent loop to handle member tool calls, meaning calls to the tools within the toolset.

The same 400 and the same replacement apply to Claude Opus 5.6, to Claude Opus 5.5 on the Claude API, and to Claude Fable 5.2 and Claude Mythos 5.2 on every platform except Amazon Bedrock.